**Declaring a URL placeholder in `server.json`**

Dmitri has put `{tenant_id}` into the address of his Model Context Protocol (MCP) server so that each customer can fill in their own value. He still needs somewhere to explain what the value means and to say that it is required.

In the MCP Registry, currently in preview, such a placeholder is a URL template variable. It is declared in a `variables` object inside the `remotes` entry of `server.json`, next to `type` and `url`, keyed by the variable's name:

```json
{
  "type": "streamable-http",
  "url": "https://{tenant_id}.analytics.example.com/mcp",
  "variables": {
    "tenant_id": {
      "description": "Your tenant identifier (e.g., 'us-cell1', 'emea-cell1')",
      "isRequired": true
    }
  }
}
```

The key `tenant_id` matches the text between the braces. The `description` explains the value, and `isRequired` marks it as mandatory. Users provide it when configuring the server.